The Grafana MCP Server, a plugin in the Claude marketplace on claude.com, includes four tools named for alerting: `alerting_manage_routing`, `alerting_manage_rules`, `alerting_manage_silences` and `get_alert_group`. Three of them share the prefix `alerting_manage_` and end in routing, rules and silences. The fourth, `get_alert_group`, starts with `get_` instead. Alerting is one of the areas that the plugin's listing names, alongside Grafana dashboards and datasources.